A solar-panel installer's software has a quick quote chat and a slower site-survey agent, both on Claude Platform on AWS. Its engineer wants one model shortlist that lets him dial thoroughness up or down in either part. Effort, the parameter that trades response thoroughness against token use, makes this easy here, because the Messages API and Managed Agents share the same list: Claude Fable 5.2, Claude Fable 5.1, Claude Fable 5, Claude Opus 5.6, 5.5, 5, 4.8, 4.7, 4.6 and 4.5, Claude Sonnet 5.6, 5.5, 5 and 4.6, and Claude Haiku 5.5.

No Claude Mythos model is listed for effort on Claude Platform on AWS, so that family stays off his shortlist. The chat sets `output_config.effort` on each Messages API request. The agent sets `effort` on its model object or in a session's model override.